Wen maintains an internal dashboard that displays the arguments an agent passes to its tools. It runs on the Python Claude Agent SDK with `include_partial_messages=True`. Now and then a user interrupts a turn and the dashboard crashes trying to parse half a JSON object.

On a cut-off stream, `content_block_stop`, the event that closes a content block, arrives for whichever block was open, unless that block is a tool call. If `message_stop` arrives while a tool call's block is still open, Wen should treat that call's input as incomplete:

```python
if event_type == "content_block_stop":
    current_tool = None
elif event_type == "message_stop" and current_tool:
    print(f"Input for {current_tool} is incomplete")
    current_tool = None
```

Here `current_tool` is the name saved when the `tool_use` block started. The check depends on `message_stop` arriving, which holds from Claude Code v2.1.290 (Python Agent SDK v0.2.164).